Just two conditions should end a turn in an autonomous Claude Fable 5 run: the task is complete, or progress depends on input that the user alone can supply. A reply that closes with a plan, an analysis, a question, a list of next steps, or a promise like "I'll…" or "let me know when…" may signal unfinished work instead. Instructing the model to examine how its reply ends, and to carry out any such work through tool calls, counters the rare early stops of long sessions. That instruction is the last-paragraph check.